**Letting a copywriter try prompts**

The copywriter for a greeting-card generator emails draft prompts to an engineer, who pastes them in and emails back the results. She already belongs to the company's Claude Platform organization as an organization user, but she has no access to the card project.

Organization users and developers have to be explicitly added to each workspace (a separate project area), and an admin does this in the Claude Console:

1. Go to the Members page, `platform.claude.com/settings/members`.
2. Click **Add to workspace**.
3. Choose the card project's workspace, the copywriter, and a workspace role.
4. Confirm with **Add to workspace**.

Workspace User suits her, since it allows playground use only. These steps don't apply on Claude Platform on AWS or Claude Models on Google Cloud (Anthropic managed), where the cloud provider's identity and access management controls access instead.